**The user still needs an answer once compaction pauses**

Pausing threshold compaction, the Claude API's beta automatic summarization, leaves the user's question waiting. Whether or not the returned `compaction` block contains a summary, the application sends another request. With a summary, it sends the shortened list of block plus recent turns; without one, it sends the full original conversation. In Python that request is `client.beta.messages.create` with the `compact-2026-01-12` beta and a bare `compact_20260112` edit.

```python
# messages: rebuilt if a summary exists, otherwise unchanged
response = client.beta.messages.create(
    betas=["compact-2026-01-12"],
    model="claude-opus-5-6",
    max_tokens=16000,
    messages=messages,
    context_management={"edits": [{"type": "compact_20260112"}]},
)
messages.append({"role": "assistant", "content": response.content})
```